**Reply to a network ticket: "Which inbound port does the MCP tunnel need?"**

Ticket summary: the platform team is deploying an MCP tunnel on Claude Platform (research preview, access by request) so that Anthropic can reach MCP servers in our private network. The network team asked which inbound port to open, since the requests come from Anthropic.

None. Please add egress rules only:

| Destination range | Port | Protocols |
| --- | --- | --- |
| `198.41.192.0/19` | 7844 | TCP and UDP |
| `2606:4700:a0::/44` | 7844 | TCP and UDP |

These ranges belong to the tunnel edge, the Cloudflare edge servers at the far end of the connection.

You are right that MCP requests originate at Anthropic and arrive in our network. They ride on a connection that we start, though. A container called cloudflared dials from our side to the tunnel edge, the connection stays open, and Anthropic then sends requests back down it. When the tunnel is described as "outbound-only", the phrase is about who opens the connection. Requests on it still move inward.

You also asked whether cloudflared is one of Anthropic's Managed Agents. It is not, and the two are unrelated. cloudflared is Cloudflare's open-source tunnel connector, sometimes labeled the outbound connector. It makes the outbound connections and carries encrypted traffic between the edge and the proxy, Anthropic's routing container, which runs beside it.

Together, cloudflared and the proxy make up the tunnel stack. A stack attaches to a single tunnel, and we plan to replicate ours on two hosts for availability. cloudflared dials out from both hosts, so apply the rules to both.